**Q: Is there something in Anthropic's plugins that helps me make sure a release is ready before I ship it?**

Yes. The Engineering plugin in Anthropic's knowledge-work-plugins GitHub repository includes a skill called deploy-checklist, which generates a pre-deployment checklist for verifying readiness before shipping. You invoke it as a slash command followed by the name of the service or release:

```
/deploy-checklist [service or release name]
```

The plugin is designed primarily for Cowork, Anthropic's agentic desktop application, and it also works in Claude Code. To install it:

```bash
claude plugin marketplace add anthropics/knowledge-work-plugins
claude plugin install engineering@knowledge-work-plugins
```